**A locked-down agent ran a tool that wasn't on its list**

Seeing a read-only Bash command, an `Agent` call or a file read inside the working directories succeed in a locked-down Claude Agent SDK agent is normal. Such calls require no approval in `default` mode, so they also run when the TypeScript options pair `allowedTools` with `permissionMode: "dontAsk"`, listed or not. Omitting a tool from the allow list therefore won't keep it away from Claude. For a built-in tool that Claude shouldn't see at all, add the tool's name alone, with no pattern, to `disallowedTools`.